Gainsight (CS), the Claude marketplace listing that connects Claude to Gainsight CS, names 14 tools. In the order shown, they are `manage_cockpit_actions`, `manage_success_plan_actions`, `resolve_user`, `resolve_company`, `resolve_relationship`, `get_records`, `create_timeline_activity`, `fetch_timeline_activity_list`, `get_activity_types_config`, `get_object_metadata`, `get_picklist_values`, `fetch_cta_list`, `fetch_success_plan_list` and `run_query`. The listing gives these tool names under a heading called Tools, without individual descriptions.